Reviewing a colleague's pull request, a site reliability engineer notices that the new public endpoint accepts any message claiming to come from Linear. She asks how the server can tell a real delivery from a forged one. Linear webhook deliveries carry a `Linear-Signature` header, and the `linear-api` skill reference in Anthropic's claude-tag-plugins repository says to verify it. The header's value is the hex HMAC-SHA256 of the raw request body, computed with the webhook's `secret`, which is one of the inputs to `webhookCreate`. The handler takes the raw body, computes HMAC-SHA256 over it with that `secret`, encodes the result as hex, and compares it with the header. The calculation uses the raw body, so the handler needs the body as it was received.